The Ramp listing in the Claude marketplace names 17 tools. In the order shown, they are `execute_query`, `clear_table`, `load_spend_export`, `load_spend_exports`, `load_purchase_orders`, `load_cards`, `load_limits`, `load_entities`, `load_departments`, `load_users`, `load_memos`, `load_locations`, `load_spend_programs`, `load_vendors`, `get_ramp_categories`, `submit_feedback` and `get_current_user`. The list appears under the heading "Tools" and gives names only, without a description of each one.